**Q: New to Claude here. People mention turning the "effort" up or down for Opus 5.5, but where is that control?**

It sits behind the model name. In Claude, click the model name next to the send button and choose Effort. Claude Opus 5.5 is set to Medium by default, so that is the level you are using if you have never changed it. Anthropic's November 12, 2026 guidance for knowledge work suggests staying at Medium to begin with and moving to High when Medium stalls, because higher settings think longer and cost more without always producing better work.